**Q: My executor's system prompt opens with "You can ask the advisor if unsure." Can I append Anthropic's suggested coding blocks at the bottom?**

Move them to the top. For Claude's advisor tool (beta), which lets the executor model consult a higher-intelligence advisor model, the two suggested blocks are meant to be prepended, ahead of any other sentence that mentions the advisor. Your current opening line is such a sentence, so it has to follow them.

The order is fixed as well. The timing block, which says when to call, comes first. The advice-handling block, which says how to treat the reply, sits directly after it. That arrangement is intended for coding tasks where you want consistent advisor timing and roughly two to three calls for each task.